**Where Claude's memory travels: a comparison by surface**

Claude's memory is what Claude remembers from a user's chats. Whether it is read or written depends on where the work happens.

| Where you work | Uses memory | Adds to memory |
|---|---|---|
| Claude Cowork running in the cloud | Yes, what chats have taught it | Yes, carried back to chat |
| Claude Cowork running locally on your computer | No | No |
| Claude Duet (research preview; Pro, Max, Ultra) | Yes | Yes |
| A chat or Cowork task started with "Memory" off | No | No |

The cloud case explains why a Cowork task asked to draft an update for a manager can already know who the manager is and how they like updates written.

Projects add a layer. Each Claude project holds a memory of its own. Work inside a project draws on that memory plus memory from chats outside of projects, but not on another project's memory. New memory goes to the project, and with memory turned on Claude can reference it in chats outside of projects too. Turning off "Use account memory," found under Memory on the project's page, keeps that project's memory fully separate.

For a one-off exception, open a new chat, click the "+" menu, and turn off "Memory." Only that chat or Cowork task is affected. Decide before starting, because the memory setting is fixed when the task begins and can't be changed later. Turning memory off for a single chat is available on the web, in Claude Desktop, and in the latest version of Claude Mobile.